**Q: We're choosing a Claude model for a chat product with thinking enabled. Which ones keep the cached history when the user sends an ordinary follow-up?**

A: Pick a model that preserves thinking blocks by default. On these, passing non-tool results (content other than a tool result) to a request with thinking keeps the messages cache valid:

- Every Claude Fable and Claude Mythos model
- Claude Opus 4.5 and later Opus models
- Claude Sonnet 4.6 and later Sonnet models
- Claude Haiku 5.5

Other models strip all previously cached thinking blocks from context, and any messages that follow those blocks are removed from the prompt cache. The tools and system caches stay valid in both groups, so the difference lies only in the messages cache.